**Does an MCP server need separate token validation for Managed Agents?**

No separate validation routine is called for. A team running an MCP server already checks incoming access tokens, and that same validation applies to a token held by an agent in Claude Managed Agents. The grant-specific checks (issuer, `typ`, signature, replay and the rest) run earlier, at the OAuth authorization server, before it exchanges Anthropic's signed JWT for the access token. That JWT is the workload authorization grant, offered in beta by request.